Every time someone updates the appointment-triage plugin at a chain of veterinary clinics, an analyst adds a spreadsheet row with the uploader, a summary of changes, and the skills inside. The spreadsheet is usually behind.

The Plugins API for Claude Enterprise organizations already records this. Each upload creates a plugin version, an immutable snapshot of the plugin's files from that upload. The version carries the same fields the plugin shows for its served version (the one members receive), but describing this snapshot: `display_name`, `description`, `manifest_version`, `content_scan`, `components` and `reach`. It adds two more. `created_by` says who uploaded it, and `release_notes` holds the text sent with the upload, which claude.ai also shows in its version history.

The analyst can read these objects from `GET /v1/organizations/plugins/{plugin_id}/versions` using an Enterprise Admin API key with the `read:plugins` scope.